`platform-efs-attestation-2026-11-05` is the beta value that, as of version 2.17.0 (2026-12-07) of Anthropic's `ant` CLI, had to be passed to read or write `policy_attestations` on beta user profiles. Each value in `policy_attestations` is an object, or null to withdraw it. The eligibility list methods send this beta value themselves. Passing `user-profiles-2026-08-18` or `user-profiles-2026-09-04` returns the older format, which the updated types do not describe.